**Claude Desktop before 18.19841.1 and rewritten rejections**

Versions of Claude Desktop on 3P earlier than 18.19841.1 don't recover when an LLM gateway modifies the provider's rejection of thinking blocks, an error that arises on models with preserved thinking. Changing the rejection's status code or replacing its message makes each later message in the conversation fail. For these versions the gateway needs to pass along the provider's status code and error body exactly as it received them.